A software vendor refuses on-site inspections and offers only reports from an outside auditor. The startup's sole in-house lawyer needs a middle position she can defend in negotiation.

Anthropic's legal plugin includes a compliance-check skill with a checklist for Data Processing Agreements (DPAs). That checklist verifies that the controller has the right to conduct audits and inspections, or accepts third-party audit reports. Its table of common DPA issues goes further: where an agreement gives no audit rights, or gives audit rights only via third-party reports, the risk is that the controller cannot verify compliance.

The skill's standard position combines the two approaches: accept SOC 2 Type II plus a right to audit upon cause. She can accept the vendor's report if it is SOC 2 Type II, while adding a clause allowing her company to audit when there is cause. The skill does not provide legal advice.